The morning after a product launch broadcast, an events producer needs to know who came, who signed up and never appeared, what the audience asked and how they voted. The Zoom plugin's usage-reporting guide, in Anthropic's knowledge-work-plugins repository, gathers this from four endpoints under `https://api.zoom.us/v2/report/webinars/{webinarId}/`. The `participants` endpoint covers panelists plus attendees, and its data is read from the `participants` field. The `absentees` endpoint is read from `registrants`. Both `qa` and `polls` are read from a field named `questions`. One helper function wraps each endpoint, and `Promise.all` runs the four in parallel:

```javascript
const [participants, absentees, qa, polls] = await Promise.all([
  getWebinarParticipants(webinarId),
  getWebinarAbsentees(webinarId),
  getWebinarQA(webinarId),
  getWebinarPolls(webinarId)
]);
```

The guide's `getWebinarReport` function returns the four results together as `{ participants, absentees, qa, polls }`.